**Q: My Custom UI app on Zoom Windows Meeting SDK v6.7.2.26830 doesn't use the immersive container at all. Can I leave `onImmersiveContainerDestroyed` out of my `ICustomizedUIMgrEvent` listener?**

You can't leave it out. The Virtual Method Implementation Guide in the partner-built Zoom plugin for Claude lists 3 methods for `ICustomizedUIMgrEvent` in that version and states that all 3 are always required:

```cpp
class CustomUIMgrEventListener : public ICustomizedUIMgrEvent {
public:
    void onVideoContainerDestroyed(ICustomizedVideoContainer* pContainer) override;
    void onShareRenderDestroyed(ICustomizedShareRender* pRender) override;
    void onImmersiveContainerDestroyed() override;
};
```

The first reports a video container destroyed by the SDK, the second a destroyed share render, and the third a destroyed immersive container. A missing method produces an abstract class error at compile time. When you don't need a method's functionality, the guide allows an empty stub.